**A result that nobody on the client sent**

Diego's video studio gives its agent a slow rendering tool. An editor interrupts the session mid-render, and the event log then shows a result for that render call even though Diego's worker is still busy and has reported nothing.

In a Managed Agents session on Amazon Bedrock (beta Claude API), this is how the server closes a custom tool call, a call to a tool the client runs itself. It can do so before the client answers, for example at an interrupt. A result for the id of the `BetaManagedAgentsAgentCustomToolUseEvent` then appears on the thread that made the call. This can happen whether or not the event had `evaluated_permission`.

The call is over at that point. Diego's worker should stop the render, or never start it if it was still queued, and send nothing more for that id, including a late `user.custom_tool_result`.